How much will a newer Claude model cut your bill? The answer depends on what the workload does. A 40% saving on typical workloads and a 78% saving per solved task on Anthropic's SWE-bench Pro coding subset both describe Claude Opus 5.5 replacing Claude Opus 5. A saving of up to 30% for most work and an 87% saving per solved task on that same subset both describe Claude Sonnet 5.5 replacing Claude Sonnet 5, an upgrade that also gained about 10 points of score there.